# Worked example: a shared dev VM in Claude Desktop

A platform team wants every engineer to have a saved connection to `dev.example.com` in Claude Desktop, where an SSH session runs Claude Code on the remote machine. The engineers sign in with Claude accounts. The administrator adds an entry to `sshConfigs` in Claude Code's managed settings:

```json
{
  "sshConfigs": [
    {
      "id": "shared-dev-vm",
      "name": "Shared Dev VM",
      "sshHost": "dev.example.com"
    }
  ]
}
```

**The login name.** This `sshHost` value has no `user@` prefix, so Desktop logs in with the host's `User` value from each engineer's `~/.ssh/config`. An engineer without one logs in under their local username. Had the administrator added a `user@` prefix, Desktop would log in as that username.

**The remaining gap.** A deployed connection does not confine anyone to it, since engineers can add their own `sshConfigs` entries to `~/.claude/settings.json`. Limiting hosts takes a second key, `sshHostAllowlist`, which lists hostname patterns. The team's list covers the shared VM, its devbox fleet and a bastion:

```json
{
  "sshHostAllowlist": [
    "dev.example.com",
    "*.devboxes.example.com",
    "bastion.example.com"
  ]
}
```

The pattern `*.devboxes.example.com` admits `devboxes.example.com` itself along with its subdomains. Desktop compares the patterns with the `hostname` that `ssh -G` prints for the host and refuses to connect when none matches. The jump hosts that Desktop checks, meaning intermediate hosts on the way to the target, must match a pattern as well.